Claude Tag admin settings, not GitHub's settings, are where GitHub repositories are granted to Claude. Granting them requires the **Owner** role or the **Claude Tag Admin** permission in the Claude organization. A channel manager has a narrower ability: they can add repositories to their own channel, limited to repositories that their GitHub account is an admin of.